Lena, a bootcamp student, has just written the code that connects her Python app to a tool server. To check it, she has been launching the whole chat app and typing questions, and when something fails she can't tell whether the connection or the chat logic is at fault.

A custom Model Context Protocol (MCP) client can be tested alone. In the Claude Academy course "Building with the Claude API", a small harness at the bottom of the client file opens the custom `MCPClient` class, calls one method and prints what comes back:

```python
async with MCPClient(
    command="uv", args=["run", "mcp_server.py"]
) as client:
    result = await client.list_tools()
    print(result)
```

Lena runs the client file directly. If it works, the MCP server's tool definitions appear in the output. In the course project, these include `read_doc_contents` and `edit_document`.